**Someone told me most of the Claude Code users at Cox aren't even in engineering. Could that be right? How many users are we talking about?**

That is right. Eric Pace, Head of AI at Cox Communications, said in Anthropic's June 25, 2026 Q&A that the company was on its way to 2,500 Claude Code users and climbing, and more than half of them were outside engineering. The number was one Cox was approaching at the time, in a company of 15,000 colleagues. Pace described these users as "business folks building their own agents to see what happens in the 'software for me' era."